**A planning conversation about one latency dashboard for Claude traffic**

Priya runs the observability platform at a retailer, and Tomas builds its Claude features. They use OpenTelemetry (OTel), a vendor-neutral standard in which a trace is the full record of a request and a span is one step in it.

**Priya:** I want a single latency view. Where does our Claude traffic go?

**Tomas:** Product descriptions go through Microsoft Foundry, search summaries through Amazon Bedrock, and the returns assistant calls the Claude API directly. The first two use the Messages API. The assistant uses the Messages API and Managed Agents sessions.

**Priya:** Can all of the Messages API traffic be traced?

**Tomas:** It can. Messages API tracing is available on each of the seven supported platforms. Besides our three, those are Amazon Bedrock (bedrock-runtime), Claude Platform on AWS, Claude Models on Google Cloud (Anthropic managed) and Claude Models on Google Cloud (Google managed).

**Priya:** What about the sessions?

**Tomas:** They are covered where they run now. The Claude API has OpenTelemetry for the Messages API and Managed Agents alike, on all models.

**Priya:** Should I reserve session panels for the Foundry and Bedrock services too?

**Tomas:** I wouldn't. Microsoft Foundry supports tracing of the Messages API on all models, and it is the only API listed for Foundry. Amazon Bedrock and Amazon Bedrock (bedrock-runtime) are in the same position: Messages API tracing on all models, with no other API listed.

**Priya:** Then the shared view covers Messages API requests from all three services, and the session view draws on the Claude API alone.